**One recovery path for all our clouds?**

*My handler catches Claude's "bound to a different conversation" 400 and resends with `"drop_block"`. We deploy Claude Fable 5.2 agents, and I'd like to ship that handler unchanged everywhere.*

Check one platform first. Setting `thinking.block_binding.prefix_mismatch_behavior: "drop_block"` works only under the beta `thinking-binding-controls-2026-08-01`. That beta is available on the Claude API, Claude Platform on AWS, Bedrock and Vertex. Whether Foundry supports it is unconfirmed.

For Foundry, keep the other remedy available: strip the named thinking block plus every later one (all of them if the history has `role: "system"` messages or two same-role messages in a row) and retry once.